A missing predecessor and an unrecorded strip-and-retry are both ranked Tier 4, "Stop", among the causes of preserved-thinking breaks on the Claude API. Preserved thinking, present on models such as Claude Sonnet 5.5, requires each replayed `thinking` block to match the conversation that produced it. Neither cause has a workaround. They share the tier with cost-saving prefix surgery, and the remedy for both is for the harness to stop doing them.